A backend developer at a help-desk company is adding Zoom Team Chat messages and Contact Center API calls to an internal tool. His configuration file has two empty lines for the app's identifier and its secret, and he is unsure what to call them or where to copy them from.

The environment variables hub of the Zoom plugin (in the anthropics/knowledge-work-plugins repository) lists one pair of names that covers both products:

```
ZOOM_CLIENT_ID=
ZOOM_CLIENT_SECRET=
```

According to the hub, these two keys are typically used for OAuth, the REST API, Team Chat, WebSockets, RTMS when it runs in OAuth mode, and the Contact Center APIs. Both values are in the same place. The developer opens Zoom Marketplace, selects his app, and goes to App Credentials, then copies the client ID and client secret into the `.env` file.